**Choosing the ID to put in the deny URL**

To say which connector's waiting members should be denied, a caller uses the connector's directory listing ID, which starts with `mcpd_`. That value can be read from `directory_connector.id` on a Connector Request (the members' gathered requests for the connector) or on a Connector Request Block. It goes into the `directory_connector_id` path parameter of Deny Connector Request, `POST /v1/organizations/connector_requests/{directory_connector_id}/deny`. This Claude API endpoint is part of the beta Connectors API, requires `anthropic-beta: ce-connectors-2026-09-16`, and is restricted to Claude Enterprise organizations. Claude Platform (Claude Console) organizations and organizations with HIPAA readiness enabled are excluded.